`created_by` is a field in the example response of the Claude API's Get Invite endpoint, which retrieves an organization invite by ID. Its value is a nested object, not a plain string. In the example, that object has two keys: `type`, set to `"user_actor"`, and `user_id`, holding a user's ID.

```json
"created_by": {
  "type": "user_actor",
  "user_id": "user_01WxYzAbCdEfGhJkMnPqRsTu"
}
```